# How to check which sites an MCP App view may embed

A view is one rendered instance of an MCP App's UI in Claude. When the view puts a website in an `<iframe>`, the server declares the site's origin in `frameDomains`, and Claude decides which origins it allows for the connector. The view's script can read that decision.

## 1. Read the reported list

Wait until `app.connect()` resolves, then read the list from the host capabilities in JavaScript:

```js
await app.connect();
const allowed = app.getHostCapabilities()?.sandbox?.csp?.frameDomains;
```

## 2. Pick what to render

* **`allowed` is empty or leaves out your site's origin.** Show a fallback, for example a button that sends `ui/open-link`.
* **`allowed` is missing.** Claude hasn't reported what it allowed. Load the `<iframe>` and leave the fallback visible.
* **`allowed` covers your site's origin.** Load the `<iframe>` and still leave the fallback visible, since the site must also let Claude frame it.

## 3. Account for timing in custom connectors

With a custom connector, which a user adds by URL, the user has to allow the origins. Claude lists them in the approval request for the tool that opens the view, or in a review opened from a line beside the view. Each origin shows up in the list once it is allowed, but a view that opened earlier gets an empty list. Embedded sites for custom connectors are available to a limited set of organizations, and not in every conversation.

## 4. Expect more than you declared

The list can hold origins that a directory listing allows even though this view never declared them, so the declaration isn't a limit on embedding. Declare every origin you embed regardless, because Claude can restrict a view to its declared origins.